The usual route to a linked cloud account, entering the account's ID in Anthropic's Verification Portal and proving that you administer it, has two exceptions. When your own customers use Claude through your product on Claude in Microsoft Foundry, don't link the Azure subscription yourself, because your Anthropic account team links your Foundry organization instead. When you want Enterprise Frontier Safeguards (EFS) or zero data retention (ZDR) on Amazon Bedrock, start the link from AWS.